# Decision guide: signing in to a site through Claude's cloud browser

Claude's cloud browser, which runs on Anthropic's servers, lets you take control to sign in to a website and then hand the browser back. The feature is in beta with a gradual rollout on Pro, Max, and Ultra plans (web, desktop, and mobile); Free, Team, and Enterprise plans don't include it. Three questions help you decide how to handle a sign-in.

**1. Are you comfortable with Claude seeing what you type?**
Claude can't operate the browser while you're in control, but what you enter is visible to it. Anthropic tries to hide passwords, card numbers, card security codes, and one-time codes. That hiding depends on how each website is built, so it shouldn't be what your decision rests on.

**2. Do you want Claude to act as you on the site?**

| Your answer | What to do |
|---|---|
| Yes | Hand the browser back while signed in. Claude remains signed in to that site in that chat or task and can act as you. |
| No | Sign out before handing back, both from the site and from any account you signed in with, such as Google or Apple. |

**3. What is still open?**
Any pages that are open at the moment of hand-back are visible to Claude.

**Timing matters if you answered no to question 2.** The hand-back button isn't the only way control returns. Closing the browser's panel gives control to Claude, and so does the time limit. Signing out therefore has to come before either of those.